Weeks after a pub-quiz night, the developer of a trivia-writing app finds that the conversation in which his agents drafted the questions is still stored. He had assumed that a finished job cleans up after itself.

Claude Managed Agents (beta) does not work that way. A session is a stateful resource, and its transcript persists until the developer deletes it. If he wants old quiz-drafting transcripts gone, his application has to delete them.

Multiagent orchestration, in which one agent hands work to others within a session, is not eligible for zero data retention (ZDR). The single exception is self-hosted Managed Agents under Legacy ZDR.

This data handling applies to three endpoints:

* `/v1/agents`
* `/v1/sessions`
* `/v1/environments`